"A bulleted list of field names is a to-do list. A short note is what gets the answer back today." On that reasoning, the open questions about a quote request are written up as a sendable email for the estimator, sequenced the way a person would naturally ask, and explained well enough that the customer need not reopen the file to respond. The guidance comes from the customer-inquiry-intake skill in the Claude for Manufacturing plugin.